An unattended Claude Code run can end up waiting on every permission request when something has been set up to answer those requests. That something is the permission host, and it takes one of two forms: an MCP tool named through `--permission-prompt-tool`, or the `canUseTool` callback of an Agent SDK app. The waiting happens unless the `permissions.denyInsteadOfPrompting` setting is on or the command includes `--permission-prompts none`. Runs with a host are where that flag makes the most difference.